**Q: I keep seeing "AI-native" and "agents" attached to the Model Context Protocol. What does Anthropic mean by that?**

Anthropic's point is that traditional software is built for humans using web interfaces. The Model Context Protocol (MCP) provides a parallel interface designed for AI interaction, which Anthropic says allows applications to become AI-native and produces better, more reliable integrations between AI models and the tools people already use.

On agents, Anthropic calls MCP a foundational protocol: it creates the infrastructure for AI agents to access any number of services and tools. The claim depends on adoption. As more applications adopt MCP, Anthropic says, AI agents that independently handle complex, multi-step workflows become increasingly practical.